**Q: What is a "beta header" on Claude Platform, in plain terms? A concrete example would help.**

It is an identifier you attach to a request to access experimental features and new model capabilities before they become part of the standard API. Task budgets are one such feature. On select models they give Claude an advisory token total for a full agentic loop, and `task-budgets-2026-03-13` enables them. In the Python SDK, the `betas` argument carries it:

```python
client = anthropic.Anthropic()

with client.beta.messages.stream(
    model="claude-opus-5-5",
    max_tokens=128000,
    output_config={"task_budget": {"type": "tokens", "total": 80000}},
    messages=[{"role": "user", "content": "Trace this bug and propose a fix."}],
    betas=["task-budgets-2026-03-13"],
) as stream:
    response = stream.get_final_message()
```

This Messages API call gives Claude Opus 5.5 an 80,000-token target. The API doesn't stop the model at that number.